**Q: One session, two memory stores: one the agent updates, one attached read-only. What path policy does the worker end up with?**

With `EnvironmentWorker`, the SDK helper that handles polling, setup and tool runs for a self-hosted Claude Managed Agents environment (beta), the policy is set for you. Each attached store has a local copy at `/mnt/memory/<store>/`, and the worker adds both directories to `allowed_roots` (TypeScript: `allowedRoots`; Go: `AllowedRoots`), which lets `read`, `write`, `edit`, `glob` and `grep` reach them.

The store attached with `access: "read_only"` gets a second entry, in `read_only_roots` (TypeScript: `readOnlyRoots`; Go: `ReadOnlyRoots`). `write` and `edit` refuse paths under that directory, while the other store's directory isn't added to that list. Both lists are options of `AgentToolContext` and bind only the file tools. They are not a sandbox, and `bash` commands are not constrained by them.